**Host names with no dot inside the sandbox**

A host name with no dot in it gets an extra lookup inside the Claude Desktop on 3P sandbox, the isolated environment where task commands execute. When the name alone doesn't resolve, it is looked up under the device's DNS search domains. One example is a proxy that the PAC (proxy auto-configuration) script names as `proxy-server`. A name with a dot in it is looked up as written.